`MODE_ENTER`, `MODE_REFRESH` and `MODE_EXIT` are the three reminders in Anthropic's Python example of an orchestration mode, a Claude API session switch for default parallel subagent fan-out. Each is a mid-conversation system message, which requires a supporting model and platform. `MODE_ENTER` is the full text, sent once when the mode turns on. `MODE_REFRESH` is a single line, re-sent only after several user turns. `MODE_EXIT` goes out once when the mode turns off. One constant sets the refresher interval:

```python
TURNS_BETWEEN_REFRESHERS = 10
```